Mateo reviews open-source submissions and clones strangers' repositories all day. In one fresh clone he wants to see which tool servers the project declares, but he does not want merely looking at the list to start any of them.

Claude Code 2.1.196 (June 29, 2026) made a security change for this case. A repository declares MCP (Model Context Protocol) servers in `.mcp.json`, and it could approve those servers itself through a committed `.claude/settings.json`. From that release, `claude mcp list` and `claude mcp get` no longer spawned servers that a repo had self-approved in this way.

```bash
claude mcp list
```

Untrusted workspaces showed `⏸ Pending approval` instead. Since earlier versions did spawn such servers, Mateo should confirm with `claude --version` that he has 2.1.196 or later before listing servers in an unfamiliar clone.